Creating, deleting and searching tasks, getting at-risk or suggested tasks, and starting, stopping or logging a task are the actions named by these tools for Claude:

```
create_reclaim_task
delete_reclaim_task
search_reclaim_tasks
get_at_risk_tasks
get_suggested_tasks
start_task
stop_task
log_task
```

They come from the Claude marketplace listing for Reclaim.ai, which offers advanced scheduling for personal and work calendars and shows these task tools beside its calendar event tools.